A developer at a travel agency has been declaring a dozen separate tools by hand so that Claude can open pages, take pictures of them and click buttons. Every new action means another schema to write and another branch in her dispatch code.

The browser toolset in the Anthropic Python SDK, used through the beta Messages API (`client.beta.messages`), replaces that list. `browser_toolset_20260801` is a toolset: one entry in `tools[]` that declares a whole family of member tools, among them `navigate`, `screenshot` and `left_click`.

Each call still arrives as an ordinary `tool_use` block. Its `name` is the member, for example `navigate`, and its `toolset_name` is `"browser"`, which tells browser calls apart from calls to her other tools. The SDK ships no browser driver, so she supplies one by subclassing `BetaAbstractBrowserToolset20260801` and passes an instance of it in `tools`.